**Status: Active and Paused (Claude Code Desktop scheduled tasks)**

**Status** is a control on the detail page of a local scheduled task in Claude Code Desktop, the page that opens when you click a task in the **Scheduled** list (**Routines** in apps showing the earlier name). It toggles between two values. Setting it to Paused pauses the task's scheduled runs, and setting it to Active resumes them. A daily code review, for example, can be set to Paused before a week away and returned to Active afterward.